Grace administers tools for a property management company and is connecting Claude to a document-signing service. She fills in every field, saves, and sees a message that gives her little to go on:

```
Failed to create egress credential. Check your inputs and try again.
```

This error can appear when saving the custom connector form in Claude Tag, and it doesn't name the cause. Two values are worth checking first:

- **Allowed websites**: check each host against the host rules. The field takes the API's host, such as `api.example.com`. A wildcard is allowed as the leftmost label, but `*` alone is not.
- **Private key (PEM)**, for the **OAuth 2.0 JWT bearer** credential type: it must be a PEM-encoded RSA private key without a passphrase. A JWK (a JSON object) pasted as-is, a non-RSA PEM key and a key with a passphrase all fail on save.

After correcting these, Grace saves the form again.